**I saw an `attributes` field on federation rules and hoped to pull named values out of token claims with it. Can I set that on an update today?**

Not yet. The `attributes` body parameter of the Claude API's Update Federation Rule endpoint (`POST /v1/organizations/federation_rules/{federation_rule_id}`) is defined as a map of CEL expressions in the form `{name: expr}`, each extracting a named value from claims. By design, sending a map replaces the existing expressions and sending null clears them. The feature is not yet supported, however, and any non-empty value is rejected with a 400. If an update that includes a populated `attributes` map fails, remove that field and resend the rest of your changes.